**Pointing a spend limit at a member, a workspace or the organization**

To cap one Claude Enterprise member, give that person's tagged ID in an object like `{"type": "user", "user_id": ...}`. To cap one workspace of a Claude Console organization, give the workspace's tagged ID in `{"type": "workspace", "workspace_id": ...}`. For the Claude Console organization as a whole, `{"type": "organization"}` is enough. The last two are in an early access preview. Whichever object is chosen becomes the `scope` body parameter of Set Spend Limit, the Claude API's beta `POST /v1/organizations/spend_limits` method.